An associate dean, Daniel, is reviewing how the school's clinics run and asks a director which operational failure worries her most and why a shared record is worth keeping.

The `deadlines` skill in the legal-clinic plugin of Anthropic's claude-for-legal repository takes a position on this: it states that a clinic's biggest operational risk is a missed deadline. Its reasoning rests on how clinics are staffed. Students carry several cases at once, work part-time and turn over every semester. A deadline that exists only in one student's head can be lost in three ways the skill names: dropped at handoff, forgotten during finals week, or missed when a student unexpectedly withdraws from the clinic. The skill's answer is to serve as the central operational record, with deadlines logged through `/deadlines --add` into a clinic-wide ledger.